**Q: So if one jurisdiction is lenient and another is strict, the ai-governance-legal triage goes with the strict one?**

Yes. The use-case-triage skill in Anthropic's claude-for-legal repository states the rule in one line: "A use case that crosses jurisdictions gets the strictest applicable treatment, not the most convenient one."

To get there, Claude is told to ask where the affected people are and to check the proposed AI use case against every regime in the practice profile's `## Regulatory footprint`. One of the skill's examples is a use case that is low risk under the Australian AI Ethics Framework but may be high-risk under the Colorado AI Act if Colorado residents are affected. Where both regimes apply, the stricter treatment is the one that governs the triage.